**Is `/v1/organizations/usage_report/claude_code` the same everywhere Claude is offered? Part of our company goes through AWS.**

No. That endpoint is the Claude Code Analytics API, the Admin API endpoint for daily Claude Code usage and productivity metrics, and it is available on the Claude API. For Claude Platform on AWS, the place to view Claude Code usage is the **Usage** page in the Claude Console.

For your company, that means two routes. The group on the Claude API can call the endpoint with Admin API credentials, such as a Console Admin API key. The group on Claude Platform on AWS should open the Claude Console and read its Claude Code usage from the Usage page instead.